A product manager with a launch due Friday hopes that adding the Convex integration to Claude will let her get the app scaffolded, edited, checked against its live data and shipped without her developer. She asks whether it can do those jobs.

It cannot. The tools of the Convex connector in the Claude marketplace return instructions and reference material only. They do not execute commands, modify projects, inspect customer databases or deploy applications. This holds for all four tools: `start_convex_app`, `add_convex_to_existing_project`, `get_convex_scaling_guidance` and `get_runbook`. For example, `start_convex_app` returns a scaffold command but does not run it. Her launch plan therefore still needs her developer to run the commands, change the code, look at the database and deploy the app, using the connector's guidance as a reference.